Priya manages an architecture office and organizes its yearly team trip. She has always split the work in two: one afternoon gathering prices and weather, and another making the spreadsheet presentable with colored cells, sums and photos.

The Claude app handles the research and the spreadsheet design simultaneously. Claude can search online for current travel information and generate a spreadsheet file with formulas, embedded images and conditional formatting, which styles cells according to their values. Priya first toggles Web Search on in the chat bar. In the new Claude experience that toggle does not exist, and Claude searches the web when it helps. She then sends one request that covers both halves of her old routine: research the candidate cities, and build a comparison spreadsheet with color-coded ratings, calculated costs and a thumbnail photo of each place.